**Cosine similarity as the retrieval measure in RAG**

Cosine similarity is the cosine of the angle between two vectors, and it is how a vector database decides which stored embedding is "closest" to a query. In a retrieval-augmented generation (RAG) pipeline for Claude, document chunks and the user's query are both converted into embeddings, which are numerical vectors. The application asks the vector database for the stored embedding closest to the user query embedding, and the chunk behind that match becomes the retrieved context.